**Q: I'd like my report to show a downside and an upside as well as my main estimate. How does the initiating-coverage template handle that in the DCF?**

It uses a scenario analysis table. Under DCF Analysis (discounted cash flow), the report template of the initiating-coverage skill in Anthropic's anthropics/financial-services repository gives one row each to the Bear, Base and Bull cases. Every row reports three figures: enterprise value, equity value and price per share.

```
Scenario      Enterprise Value    Equity Value    Price/Share
Bear Case     $XXbn              $XXbn           $XX
Base Case     $XXbn              $XXbn           $XX
Bull Case     $XXbn              $XXbn           $XX
```